### Where does an ID like `sevt_abc123` belong in a tool reply?

An agent in Claude Managed Agents requests a custom tool by emitting an `agent.custom_tool_use` event, and that event has its own `id`, for instance `sevt_abc123`. A Python client copies this value into its reply so that the output is attached to the right call. The output travels as a list of blocks, each shaped like `{"type": "text", "text": "..."}`. On the `user.custom_tool_result` event, the copied ID goes in `custom_tool_use_id` and the list of blocks goes in `content`:

```python
{
    "type": "user.custom_tool_result",
    "custom_tool_use_id": "sevt_abc123",
    "content": [{"type": "text", "text": "..."}],
}
```